Bullets or paragraphs? For Claude Fable 5.2 reports, Anthropic's suggested answer is flowing prose where ideas connect and bullets only for separate items. The same instructions ask for main points up front, progressive disclosure (ordering sentences so that each makes sense when reached), and plain descriptions in place of labels invented mid-task. They call for mostly ASD-STE100 Simplified Technical English, meaning short active sentences with one idea each and one steady word per thing, and for brevity that retains key context. All of this comes from the "Communicating clearly" system prompt text.